**So, someone cleaned up disk space on our Docker Compose host and the whole `data/` folder went with it. Now the Claude Enterprise MCP tunnel needs its server certificate renewed and Docker says `bind source path does not exist`. Where do I begin?**

Begin with the directory, not the certificate. Docker can report `bind source path does not exist` when all of `data/` has been lost, and creating the data directory again comes before any renewal step.

After that, continue according to your install. If the setup component issues the certificate, renew on the first host. If you issue it, renew it yourself. An added host that copies its certificate from the first host doesn't renew; it receives a copy of the new certificate.